**Working out which spend limit a Claude Enterprise member is under**

A member with no limit of their own, and no group that has one, has no spend limit applied on a Claude Enterprise plan. Once that member joins a group with a spend limit, the group's amount governs them; among several such groups, the Multi-group spend limit setting picks the higher or the lower. An individual limit outranks all of this, whatever groups the person is in. The outcome of checking individual first, group second and none last is the member's effective spend limit.